"AI capabilities and limitations" is one of the starting points in the AI Fluency collection on Claude Academy. Its goal is an accurate mental model of what large language models can and cannot do. Five topics make up its coverage: next-token prediction, knowledge, working memory, steerability, and context limits.